**`Subprocess initialization did not complete within 60000ms`**

This error concerns a Claude Code process started by the VS Code extension or by an Agent SDK application. The process did not report that it was ready before the time limit ran out, and the extension or application responded by stopping it. Several things can each produce the delay: slow plugins, slow MCP servers, hooks, disks, or the network. The message comes from the launching program rather than from Claude Code.